One list named "TAGS" should hold every tag available for ERP rules on Tres Finance, even though the tags come from two places: classification activities and custom activity labels. The reason given is that the rule engine treats the two kinds as interchangeable. Showing them to the user as separate categories is ruled out. Claude receives this direction from `tres-erp-rule-suggestions`, a skill in the TRES Finance plugin for Claude Code.